# Who holds the plan: three ways to run a multi-step task in the Claude Agent SDK

A multi-step task in the Claude Agent SDK can be organized in three ways: a single agent, subagents, or a dynamic workflow. One question separates them, namely who holds the plan. (Dynamic workflows are a Claude Code feature that requires v2.1.154 or later.)

**The single agent.** One agent works through the task step by step. Claude chooses the next action turn by turn, and whatever it learns along the way stays in its own context window. The piece you can reuse later is the prompt.

**Subagents.** A lead agent spawns workers and hands them parts of the job. Control has not moved: Claude still decides turn by turn what runs next. The workers' intermediate results collect in the lead agent's context window. What carries over from one run to another is the set of worker definitions.

**The dynamic workflow.** Here the plan is a JavaScript script that Claude writes and the runtime executes. The script, rather than Claude, determines what runs next, and intermediate results are held in script variables instead of a context window. The repeatable unit is the orchestration itself.

Comparing the three shows that the first two share a controller and differ in how the labor is divided, while the third changes the controller. Consider checking ten claims in a draft report. A single agent reads and judges each claim in sequence within one context. A lead agent delegates claims to workers and reads their answers back. A workflow script spawns the checking agents, stores each verdict in a variable, and applies filtering, loops, and verification passes in plain code.